**Helper scripts, snippets and worked examples as proposed changes**

Helper scripts, code snippets and worked examples all count as valid proposed changes in the `/claude-api hillclimb` workflow, where a Claude-powered app is edited and re-scored against a fixed eval each round. A change does not have to be prose. The test is which form would guide the model better: when a concrete script, snippet or example would do more than one more paragraph of instructions, it should be written instead. Claude can choose the form freely unless the user objects, and the user's off-limits list remains a hard constraint.